Three numbers disagree after a demo of an insurance-form explainer, and the QA tester files a bug. The customer's spend moved almost at once, its usage figure stayed put, and the vendor's own page showed no new request.

The lag is expected. For Linked billing (beta), which bills Claude API requests to a customer's Claude organization, each Claude Console figure updates on its own schedule:

| Page | Figure | Timing |
| --- | --- | --- |
| Customer's Linked platforms | App's spend this month against the cap | Within about a minute |
| Customer's Linked platforms | App's cost and usage this month | Every few hours |
| Operator's User profiles | **Requests** and **Tokens** | About once an hour, though a request can take a few hours to appear |

For a prompt check, the tester relies on the spend-against-cap figure, visible to the customer organization's members with the Admin or Billing role.